An administrator at a marketing agency is moving all of Claude's service logins into a script. Most are tokens and passwords, but one is an OAuth sign-in, and she can't tell whether her script can manage that one too.

The Claude Tag API, in beta for organizations on a Claude Enterprise plan, accepts four credential types for a bundle. She sets `auth.type` to one of them and puts its fields beside it inside `auth`: `bearer` for an API key or token in an HTTP header, `basic` for a username and password, `gcp_service_account_key` for a Google Cloud service account, and `oauth2_jwt_bearer` for a private key in the OAuth 2.0 JWT bearer flow.

Other types, including OAuth sign-ins, are read-only in the API. Her script can list that credential, but she adds, changes and deletes it in claude.ai.